The plan at a wedding-catering company was to copy the developer's laptop folder onto a rented server and call it launched. That folder holds the containers that let Claude reach the company's private menu and staffing tools.

What she built is the quickstart stack for MCP tunnels on Claude Platform, which connect Claude to a private MCP server. The feature is in research preview and requires requesting access. The quickstart uses Docker Compose with manual credential provisioning and is meant as the shortest path for local testing. Production has two separate paths:

- **Deploy with Docker Compose** is a hardened deployment on a single host. It works with or without programmatic access.
- **Deploy with Helm** is a Kubernetes deployment that manages credentials automatically.

With one rented machine and no cluster, the caterer fits the Docker Compose production path. A team already on Kubernetes would pick Helm.